**Output still cut off after automatic resuming**

A Python client configured with `max_resumes=3` returns a long Claude response that ends before the work is done. Either the turn needed more than its three resuming requests, or it stopped with no resumption token for the SDK to send. Because both outcomes are possible, inspecting the final response remains the application's job even when the Anthropic SDK resumes automatically with Resumable Messages, the Claude API beta feature for multi-request turns.